Claude Mythos 5.2 is Anthropic's Claude Fable 5.2 model offered under restricted access. The two names refer to the same model, so their specifications match: a 1M-token context window, 128K tokens of max output and always-on adaptive thinking. Pricing matches as well, at $8 per million input tokens and $40 per million output tokens. What sets Claude Mythos 5.2 apart is eligibility. Only organizations that have been verified through one of Anthropic's verification programs can use it.